Fragmented, highly specialized and complex biological data is one obstacle to building AI for life sciences. Nuanced scientific workflows that machines often find opaque are another, and significant intellectual property concerns are a third. Together these make the field uniquely challenging for AI, in the view of Anthropic's customer case study on Benchling, the R&D platform for biotech.